To admit only `inference-worker@my-project.iam.gserviceaccount.com` to the Claude API through Workload Identity Federation (WIF), a developer needs two values from Google Cloud. One is that address itself. The other is the account's numeric unique ID, which Google never reuses and which this command prints:

```bash
gcloud iam service-accounts describe inference-worker@my-project.iam.gserviceaccount.com --format='value(uniqueId)'
```

Both go into the Anthropic federation rule as exact matches, so a Google identity token that agrees with only one of them does not satisfy the rule. The complete number belongs in `claims.sub`, and the address belongs beside it in `claims.email`.